**Reviewing a teammate's `input_schema` for a Claude API tool tomorrow. What should be on my checklist?**

Check three things in the JSON Schema that describes the tool's inputs:

1. Every property has its own `description`.
2. Any parameter with a fixed set of values declares them with `enum`.
3. `required` lists only the parameters that are truly required. The rest are optional and have defaults.

This schema passes:

```json
{
  "type": "object",
  "properties": {
    "title": {"type": "string", "description": "Short ticket title"},
    "priority": {
      "type": "string",
      "enum": ["low", "normal", "high"],
      "description": "Ticket priority; defaults to normal"
    }
  },
  "required": ["title"]
}
```

A ticket can't exist without `title`, so it is required. `priority` has three possible values and a sensible default, so it gets an `enum` and stays out of `required`.